A nightly Python script for a garden center asks Claude to check the weather and total up some order quantities, then emails the answer. The author wrote a loop that discards every message except the last, and it feels like wasted code.

The Anthropic Python SDK's beta tool runner, which runs tools when Claude calls them, has a shortcut for this. Create the runner with `client.beta.messages.tool_runner(...)`, then call `runner.until_done()` to get the final message directly when intermediate messages aren't needed. Here `get_weather` and `calculate_sum` are functions defined with the `@beta_tool` decorator:

```python
client = anthropic.Anthropic()
runner = client.beta.messages.tool_runner(
    model="claude-opus-5-6",
    max_tokens=1024,
    tools=[get_weather, calculate_sum],
    messages=[
        {
            "role": "user",
            "content": "What's the weather like in Paris? Also, what's 15 + 27?",
        }
    ],
)
final_message = runner.until_done()
for block in final_message.content:
    if block.type == "text":
        print(block.text)
```

The printed text is what goes into the email.